**The `show_chart` tool**

`show_chart` is the one custom tool in the assistant-ui × Claude Managed Agents quickstart, and it is executed by the client. Managed Agents doesn't run it. When the spreadsheet analyst calls it, the session parks, and the tool's card draws an inline SVG chart from the tool's input. The session controller, the app code that handles replay, the live stream and sends for each session, then answers with a `user.custom_tool_result` reading "Rendered to the user in the chat." so that the agent continues.